# Glossary: image-size terms in the Claude Messages API

**Visual token.** The unit of image cost for Claude, one token per 28x28 pixel patch. Anthropic's Python reference code computes it as `math.ceil(width / 28) * math.ceil(height / 28)`.

**Fitting size.** Dimensions that pass three tests in that code: width rounded up to a multiple of 28 is within `max_edge`, height rounded the same way is within `max_edge`, and the token cost is within `max_tokens`. For an image that fails, the code binary-searches the long edge, derives the short edge as `max(round(long_edge / aspect_ratio), 1)`, and treats a portrait image by swapping width and height.

**`transformations`.** An optional field of an image content block in a Messages request. It is a sibling of `type` and `source`, outside the `source` object:

```json
{
  "type": "image",
  "source": { "type": "base64", "media_type": "image/png", "data": "..." },
  "transformations": { "oversized_image": "error" }
}
```

**`oversized_image`.** The key inside `transformations` that decides the fate of an image too large for the model. With `"downsize"`, which applies when the field is omitted, Claude shrinks the image automatically. With `"error"`, the API refuses the request.

**Marked image.** Any image block that sets `"oversized_image": "error"`.

**Padding.** Empty space that Claude adds without discarding content. Padding, format conversion and orientation correction all continue whichever `oversized_image` value is set.

**Hard limits.** A cap of 8,000 px on the longest side, plus a stricter per-image limit on many-image requests. Exceeding them causes a separate rejection, and neither `"downsize"` nor `"error"` gets an image past them.

**`document` block.** A content block that does not accept `transformations`, because PDF pages are rasterized server-side at dimensions outside your control. An image block nested inside a document's content takes the field like any other image block.